PTC, short for programmatic tool calling, changes how Claude strings tool calls together on the Claude API. Claude writes code that invokes tools as functions, so several calls are composed into one script. That script runs in the code execution container, the Anthropic-hosted container of the server-side code execution tool. Standard tool use, by comparison, makes a separate round trip through Claude's context for each call.